**Q: Is there a way to let Claude look things up on the live web through Tavily?**

Yes. Tavily is a connector listed in the Claude marketplace, at claude.com/marketplace/plugins/tavily-connector, and its purpose is to give Claude real-time web access. The listing carries the tagline "Connect your AI agents to the web." and offers an "Add to Claude" button for connecting it. Real-time access here means Claude can work with what is on the web now, through Tavily, when it answers a question or carries out a task.